Every new account manager at Priya's agency gets an onboarding email with a block of text to paste in as instructions for Claude. Half of them paste an outdated version, and some never do it.

Claude Desktop v20.10192.0 (2026-12-29) added `managedProjects` for third-party (3P) deployments, which fits this need. It provided ready-made projects with instructions for Claude, and each user got a copy. Priya's administrator can define the account management project once in `managedProjects` and retire the email. Updates came with a condition: an administrator's later changes reached only the copies that users hadn't changed. If an account manager edits their own copy, a revision that the administrator makes afterward won't arrive there, so Priya should tell the team about this before they start customizing.